**I want `auto` permissions on both the built-in tools and my custom one in Claude Managed Agents. Same JSON in both spots?**

The policy value matches, but the nesting differs. In the `tools` array of `POST /v1/agents` (beta `managed-agents-2026-04-01`), the built-in toolset takes it inside `default_config`:

```json
{
  "type": "agent_toolset_20260401",
  "default_config": { "permission_policy": { "type": "auto" } }
}
```

On a `custom` entry it is a direct field, a sibling of `name`, `description` and `input_schema`:

```json
"permission_policy": { "type": "auto" }
```

Don't read `auto` as "never asks". Under this policy a tool call can pause and wait for your approval. Answer `deny` when nobody is watching the run, and never answer `allow` to every paused call.